**Q: My app should post in Zoom chat so the message shows up under the person's own name. Which auth flow and endpoint?**

Use User OAuth with the authorization code grant, and call the Zoom Team Chat API. The team-chat skill in the Zoom plugin (partner-built, in Anthropic's knowledge-work-plugins repository) recommends this flow whenever messages or actions should appear as a user. The typical endpoint it gives for sending a message as the user is:

```
POST /v2/chat/users/me/messages
```

This is the user-level side of Zoom Team Chat. Its calls need a user token that carries the right scopes, typically `chat_message:write` for this kind of integration. Messages that should come from a bot use a different API, the Chatbot API, with client credentials.